**Overwrite the counter, don't increment it**

Consider a usage meter for streamed Claude Messages API responses that sees `output_tokens` of 10 in one event and 15 in a later one. The correct total is 15, and a meter that adds the two and reports 25 has counted tokens twice. The later number already includes the earlier one, so the meter should replace its stored value each time. This follows from how the `usage` field of `message_delta` events works: its token counts are cumulative.